A finance manager at a retail chain wonders whether Claude, once connected to Tableau, has any means of reaching the underlying data that feeds her reports, beyond the finished charts.

In the Tableau plugin for Claude, made by Tableau, the tools for that layer carry the word "datasource" in their names. The marketplace listing shows four of them:

```
list-datasources
delete-datasource
query-datasource
get-datasource-metadata
```

Going by their names, they cover listing data sources, deleting one, querying one and getting its metadata. The manager's main interest falls on `query-datasource` and `get-datasource-metadata`, with `list-datasources` for seeing what exists. She also notes that the set is not limited to reading, because `delete-datasource` is among the four data source tools that the plugin includes.